**Q: We publish an SDK on npm and have a Claude Code plugin for it. How can the plugin be recommended to people whose projects already use our package?**

Add a `manifestDeps` signal to the plugin's entry in `marketplace.json`. Claude Code then suggests the plugin once Claude has read a `package.json` that depends on your package, written here as `<SDK_PACKAGE>`:

```json
{
  "name": "your-plugin",
  "source": "./plugins/your-plugin",
  "relevance": {
    "signals": {
      "manifestDeps": [
        {
          "file": "[/\\\\]package\\.json$",
          "pattern": "\"<SDK_PACKAGE>\"\\s*:"
        }
      ]
    }
  }
}
```

Both values are regular expressions. In `file`, `[/\\\\]` matches forward-slash and backslash separators, and `\\.` makes the dot literal. Each regex backslash is written twice because the string sits in JSON. Terminal users see the suggestion only after an administrator allowlists the marketplace in managed settings.